**The Setup window's firewall allowlist in Claude Desktop v3.6556.1**

The firewall allowlist in Claude Desktop's Setup window, for third-party deployments, grew in v3.6556.1 (2026-10-22). It began listing `hcaptcha.com` and `*.hcaptcha.com`, which are for sign-ins on Anthropic's pages: Claude Console, the admin console and Claude.ai import. It also began listing the hosts of MCP servers and plugin marketplaces that a bootstrap server or the admin console delivers. Administrators need to export the list again. Update checks changed in the same release: they use `releases.claude.com` when `bootstrapUrl` is on `config.claude.com` and `bootstrapEnabled` is not off, even with `updateViaUpdatesHost` off.